**The Organization page and programmatic tunnel deployments**

The organization ID is a UUID displayed on the Claude Console's Organization page, `platform.claude.com/settings/organization`. An MCP tunnel deployment that uses programmatic access, where the stack authenticates through Workload Identity Federation, needs it along with the federation rule ID. Both come in addition to the tunnel ID and tunnel domain. MCP tunnels are in research preview on Claude Platform.